**Case study: a team moves off Claude 1 in September 2024**

Consider a hypothetical team whose product-description writer still called a Claude 1 model through the Claude API. On September 4, 2024, Anthropic announced that the Claude 1 models were deprecated, and the team began looking for a new model.

Its candidate was Claude Sonnet 3.5. That model had been available since June 20, 2024, when Anthropic described it as its most intelligent model yet. The release spanned the Claude API, Amazon Bedrock and Vertex AI, so the team could remain on the Claude API.

The old prompt had no tests. Two Developer Console features, both released on July 9, 2024, filled the gap. First, the team let Claude generate test cases for the prompt automatically, rather than writing each one by hand. Second, it wrote a revised prompt and opened output comparison mode, which showed the outputs from different prompts side by side. The team kept whichever wording read better.

A budget question remained: what did the service cost after the switch? The Usage and Cost tabs, part of the Developer Console since June 27, 2024, broke API usage and billing down by dollar amount, by token count and by API key. The description writer had its own API key, so the team could follow that key's figures separately from those of its other services.

The team finished before November 6, 2024, the date on which Anthropic retired the Claude 1 and Instant models.